**Q: Never touched 3D software. Can I still start using the SketchUp connector for Claude?**

A: Yes, according to the Trimble SketchUp listing in the Claude marketplace, which says: "No modeling experience required to get started." The connector turns a conversation with Claude into a 3D model, so your first step is a description of what you want to build, for example a piece of furniture. Claude then generates the model for you to open, refine and share. Note that the listing's claim is about getting started. Manually modifying a model in SketchUp is offered as one option afterward, alongside previewing the model in Claude and iterating on it with Claude and SketchUp.